**Q: We left `entra_sso` off in our Claude Office add-in setup, so I figured Claude for Outlook needs no admin consent either. Is that so?**

That's mistaken. Claude for Outlook has its own Microsoft Graph consent, separate from the `entra_sso` consent, and it is required even when `entra_sso` is off. What triggers it is deploying the Outlook manifest; a deployment without the Outlook manifest doesn't need it. Skipping it has a visible effect: every user runs into a "Need admin approval" wall the first time Claude tries to read mail. The `/claude-for-msft-365-install:consent` command of the claude-for-msft-365-install plugin provides the Graph consent URL for a Global Admin to open and accept.